**I'm new to this: how do I tell Terraform to put Claude Tag in a specific Slack channel, and how does it know which channel I mean?**

Use the resource `anthropic_beta_claude_tag_slack_channel` from the Anthropic Terraform provider. It covers the channel's whole life in Claude Tag: setting it up, managing its settings, and removing it.

You point it at the channel through the `slack` argument, which takes Slack's own workspace ID and channel ID. The resource also requires a `settings` argument. The Terraform Registry pages for `anthropics/anthropic` list the full arguments and attributes. You need a Claude Enterprise organization, because the Claude Tag API is a beta restricted to those organizations, and no Terraform resource connects the Slack workspace, which you can do in claude.ai.